Every time an outage starts, Tomás, an on-call engineer, pastes his team's incident steps from a wiki into Claude Code before asking for help. However capable the model is at engineering, it has no way to know what this particular team's runbook says.

Claude Code has a home for this: a skill, which is a procedure or a piece of team knowledge saved at `.claude/skills/<name>/SKILL.md`. Tomás could save the runbook as `.claude/skills/incident/SKILL.md`. Skills suit anything specific to how a team works, such as the way it does a release or how it wants API docs written.

The rule for `CLAUDE.md`, the instructions file loaded into every session, holds here as well: write down only what Claude can't find on its own. Tomás should keep the steps only his team knows and drop whatever Claude can learn by reading the repo.